A loop can stay unaware of postponed server tools if it always rebuilds the Claude Messages API request the same way. It keeps the history, appends the returned `content` untouched as an `assistant` message, adds a user message with the `tool_result` blocks, and repeats `tools`. It also returns the ID of any `container` in the response and resends `mcp_servers` when an `mcp_tool_use` block is waiting. That recipe is the follow-up for any `tool_use` stop, mixed or not, unless the request enables the beta Resumable Messages feature.